Organizations that already hold an Anthropic commitment can put it toward a platform for building internal apps with no developer required. The route for buying it is the Claude Marketplace, and the product is Base44. According to the Base44 listing there, the customer's existing Anthropic credits are what everything runs on.